**Q: What skills come with the AI Governance Legal plugin?**

The Claude marketplace listing for AI Governance Legal names six under "What's included":

- `ai-inventory` keeps an EU AI Act per-system inventory.
- `aia-generation` runs an AI impact assessment.
- `cold-start-interview` learns your AI governance practice and writes it to a file.
- `customize` changes one part of your practice profile without repeating the whole interview.
- `matter-workspace` keeps one client's or engagement's context separate from every other.
- `policy-monitor` keeps the AI policy current with practice.

Two of these, `cold-start-interview` and `customize`, concern how the plugin knows your practice. The other four handle the inventory, assessments, matters and policy.